**My retry on Claude Sonnet 5.5 was rejected after a Haiku 5.5 refusal**

*Same payload, and it forces a tool call. I thought retries inherited the first request's validation.*

They don't. The fallback model validates your retry as it would any fresh request, and forced tool use is accepted by Claude Haiku 5.5 but rejected by Claude Sonnet 5.5. Remove the forcing for that retry.

While you're there, review the other fields that depend on the model. `model` must be the fallback model's ID on your platform. `output_config.effort` has to be one of the effort levels that the fallback model offers. Async tools can stay only if the fallback model supports them.